**Getting `xhigh` effort and ultracode in one step in Claude Code**

Two changes can be made with a single value in Claude Code v2.1.203 or later: raising effort to `xhigh` and enabling ultracode, the setting that has Claude orchestrate dynamic workflows. In the Agent SDK, that value is `effortLevel: "ultracode"`, which an `applyFlagSettings()` request accepts. At the command line, launch with `claude --effort ultracode`. On versions earlier than v2.1.203, that launch produced the message `Unknown --effort value 'ultracode'`, and the session began at the default effort instead.